A freelance web developer clones a demo project and tries to install the dependencies for its infrastructure folder. The install is rejected as unauthorized, and pointing it at the public package registry changes nothing. The deployment notes of the Long-Horizon Coding Agent demo (LEARNINGS.md in the archived repository anthropics/riv2025-long-horizon-coding-agent-demo) describe this case. The checked-in `infrastructure/package-lock.json` had `resolved` URLs, the download address recorded for each package, pointing at an internal npm registry. `npm install` failed with HTTP 401 even with `--registry https://registry.npmjs.org`, because a lock file's `resolved` fields take precedence over that flag. The fix is to delete the lock file and regenerate it against the public registry:

```bash
rm infrastructure/package-lock.json
cd infrastructure && npm install
```